**How to set up breakout rooms with the Zoom Web SDK**

These steps follow the Breakout Rooms reference in the Zoom plugin for Claude, part of Anthropic's knowledge-work-plugins repository. Breakout rooms are smaller groups within one meeting. The methods live under `ZoomMtg.BreakoutRoom` and take an options object with `success` and `error` callback functions.

**1. Create the rooms.** Set `data` to a number, such as `data: 5`, to get that many rooms with auto-generated names (Room 1, Room 2 and so on). For chosen names, pass an array of objects:

```javascript
ZoomMtg.BreakoutRoom.createBreakoutRoom({
  data: [
    { name: 'Engineering' },
    { name: 'Design' },
    { name: 'Product' }
  ],
  success: (response) => console.log('Rooms created:', response),
  error: (error) => console.error('Error:', error)
});
```

**2. List them.** Call `getBreakoutRooms` and read `response.result.rooms`. Each entry carries its room ID in `boId` and its label in `name`.

**3. Place people.** Begin with `getUnassignedAttendeeList`, whose results arrive in `response.result.unassignedAttendeeList`. Then call `assignUserToBreakoutRoom`, supplying the room's ID as `targetRoomId` and a numeric `userId`.

**4. Open the rooms.** `openBreakoutRooms` takes its settings in `options`:

```javascript
ZoomMtg.BreakoutRoom.openBreakoutRooms({
  options: {
    isAutoJoinRoom: false,
    isBackToMainSessionEnabled: true,
    isTimerEnabled: true,
    timerDuration: 1800,
    needCountDown: true,
    waitSeconds: 60
  },
  success: (response) => console.log('Rooms opened:', response),
  error: (error) => console.error('Error:', error)
});
```

With `isAutoJoinRoom` false, participants choose for themselves, and `isBackToMainSessionEnabled` allows them to return to the main session. `isTimerEnabled` enables a countdown, `needCountDown` shows it, and `timerDuration` is counted in seconds, so 1800 means 30 minutes. `waitSeconds` is the wait before auto-join.